**Could I switch HIPAA readiness on for one workspace in Claude Platform on AWS, try it out, and have an admin turn it off later?**

Neither part of that plan works. On Claude Platform on AWS, HIPAA readiness covers the entire organization, so it can't be limited to one workspace. Enabling it is also permanent: once the configuration is on, an administrator has no way to disable it.

Another assumption to avoid is that an existing setup transfers. If a different Anthropic organization of yours has HIPAA readiness, your Claude Platform on AWS organization doesn't inherit it. Before enabling it, review which features are eligible and what HIPAA readiness leaves uncovered. Anthropic's HIPAA Implementation Guide describes the requirements and covered features.